A conference organizer hands Dmitri three late requests for the event's Windows app: let attendees move into smaller side groups, send the keynote out to an audience, and turn speech into text as it happens. He wants to know where each one starts.

The Zoom Video SDK for Windows reaches all three from the root SDK object, each through its own singleton. A subsession is joined through the subsession helper, a broadcast is started through the broadcast streaming controller, and live transcription is started through the live transcription helper.

```cpp
sdk->getSubSessionHelper()->joinSubSession(id);
sdk->getBroadcastStreamingController()->startBroadcast();
sdk->getLiveTranscriptionHelper()->startLiveTranscription();
```

Of the three calls as the Zoom plugin's singleton hierarchy guide in anthropics/knowledge-work-plugins shows them, only the first takes an argument, the `id` of the subsession to join.